**Q: math-olympiad output: always a PDF?**

Not always. The presentation pass of Anthropic's math-olympiad skill, the step that polishes a proof after it has passed verification, outputs a LaTeX-formatted proof. A PDF is an extra that depends on the environment. If `pdflatex` is available, which the skill determines by whether `scripts/check_latex.sh` returns 0, it also compiles the proof to PDF via `scripts/compile_pdf.sh`. When the presentation pass runs on a machine without `pdflatex`, its output is the LaTeX-formatted proof without the compiled PDF.